**How do I get past the Human Review error when saving a workspace with EFS storage? The Enterprise Frontier Safeguards card also says Ineligible.**

That **Ineligible** label can appear when your organization's policy requires Anthropic Human Review, and the remedy is to have an admin change the policy. The other possible cause in Enterprise Frontier Safeguards (EFS, in beta) is missing approval from Anthropic to turn Anthropic Human Review off. An Organization Admin resolves that by accepting the terms; ask your Anthropic account team if no terms are offered. When you have approval and the policy doesn't require review, reload the Claude Console page and repeat the save. Contact the account team if the error reappears.